**`decision: "block"` in Claude Code Stop and SubagentStop hooks**

The `decision` output field lets `Stop` and `SubagentStop` hooks in Claude Code control whether Claude continues. Returning `"block"` prevents Claude from stopping, and the accompanying `reason` field tells Claude why it should continue. To allow Claude to stop, the hook omits `decision`. These two fields are available in addition to the JSON output fields that all hooks can return.

```json
{
  "decision": "block",
  "reason": "The tests still fail. Fix them before you stop."
}
```